# Questions and answers: how organization structure shapes Compliance API results

**What is a parent organization?**
Each Claude Enterprise tenant has exactly one. It is the top-level container that centralizes identity, and other organizations link to it. Linked organizations come in two kinds: claude.ai organizations, in which people chat and keep content, and Claude Console organizations, in which people manage Claude API workloads.

**If a key covers the parent, will a user listing include the Console side?**
Yes. The directory endpoints, which serve organizations, users, roles, and groups, draw on every linked organization regardless of kind.

**Does the same breadth apply to content?**
No. The content endpoints for chats, files, projects, project attachments, and sessions deliver Claude Enterprise data only. What the chat, file, and project endpoints hand back are claude.ai chats, files, and projects.

**What does Claude Enterprise get beyond the Activity Feed?**
The Activity Feed is the organization's event stream. On top of it, a Claude Enterprise organization can reach the directory described above, the effective settings in force for each organization, and claude.ai chats, files, and projects. Sessions are included too, from Cowork, Claude Code, Claude Science, Claude for Microsoft 365, Claude in Chrome, Claude Tag, the new projects experience, and the Claude add-ins for Google Docs, Google Sheets, and Google Slides.

**Our Claude Console organization has no parent. Where does it fit?**
It is a standalone organization and belongs to no Claude Enterprise tenant. It calls the Compliance API with Admin API keys.